Developers who want a Claude Managed Agents agent to clone, read, or open pull requests against GitHub repositories can do so on the Claude API, on Claude Platform on AWS, or on Claude Models on Google Cloud (Anthropic managed). On each of these the capability is a beta release. The beta header that it falls under is `managed-agents-2026-04-01`.